Yesterday's signed statement said the access-event history held 212 entries, and today's says 215. A developer at a language-school booking service wants to know whether the first 212 are still the same 212.

A larger size does not settle that, but a consistency proof does. It comes from the transparency log on Claude Platform, a beta part of Access Transparency that is available to eligible customers. The signed statements are checkpoints. A consistency proof from the saved checkpoint to the later one shows that the later checkpoint is an append-only extension of the earlier, with nothing removed or changed between them.

The developer's job loads the last verified checkpoint, fetches the current one through the Compliance API, verifies consistency, and stores the new checkpoint durably. Protection against a rewritten history comes from the checkpoints the customer keeps, so losing them loses the earlier point of comparison.